**How to create, run and pause a Managed Agents deployment with the Anthropic TypeScript SDK (beta)**

Deployments are handled by `client.beta.deployments`. A deployment run, the object that running a deployment produces, has a separate namespace, `client.beta.deploymentRuns`.

1. **Create the deployment.** `create({ ...params })` sends POST /v1/deployments and returns a `BetaManagedAgentsDeployment`.
2. **Inspect or edit it.** `retrieve(deploymentID, { ...params })` is a GET on /v1/deployments/{deployment_id}, and `update(deploymentID, { ...params })` is a POST on that path. Each returns the deployment. To see many, `list({ ...params })` calls GET /v1/deployments and returns `BetaManagedAgentsDeploymentsPageCursor`.
3. **Run it.** `run(deploymentID, { ...params })` posts to /v1/deployments/{deployment_id}/run. Type the result as `BetaManagedAgentsDeploymentRun`, because this call returns the run and not the deployment.
4. **Look the run up later.** Use `client.beta.deploymentRuns.retrieve(deploymentRunID, { ...params })` for GET /v1/deployment_runs/{deployment_run_id}, or `client.beta.deploymentRuns.list({ ...params })` for GET /v1/deployment_runs, which yields `BetaManagedAgentsDeploymentRunsPageCursor`.
5. **Pause and unpause.** `pause` posts to /v1/deployments/{deployment_id}/pause and `unpause` posts to /v1/deployments/{deployment_id}/unpause. Both return `BetaManagedAgentsDeployment`.
6. **Archive it.** `archive(deploymentID, { ...params })` sends POST /v1/deployments/{deployment_id}/archive and returns the deployment. Deployments have no `delete` method.

Here `client` is an SDK client, and the ID and params variables are supplied by your program:

```ts
const deployment = await client.beta.deployments.create({ ...createParams });
const run = await client.beta.deployments.run(deploymentID, { ...runParams });
const sameRun = await client.beta.deploymentRuns.retrieve(deploymentRunID, { ...params });
await client.beta.deployments.pause(deploymentID, { ...params });
await client.beta.deployments.unpause(deploymentID, { ...params });
```